`bedrock_entrypoint.py` is the main orchestrator of Anthropic's archived Long-Horizon Coding Agent Demo: it clones the repo and starts the agent. Beside it, `claude_code.py` manages the agent session as a wrapper around the Claude SDK. Supporting modules sit in `src/`:

```
├── bedrock_entrypoint.py           # Main orchestrator — clones repo, starts agent
├── claude_code.py                  # Agent session manager (Claude SDK wrapper)
├── src/
│   ├── cloudwatch_metrics.py       # Heartbeat and metrics
│   ├── github_integration.py       # GitHub API operations
│   └── git_operations.py           # Git commit/push logic
```